When a Team or Enterprise organization wants a value to win over whatever a project or an individual user has configured for Claude Code in Claude Desktop, it has two normal delivery routes: a file the organization provides, or a remote push from the admin console. A few keys, including `sshHostCommands` and `managedMcpServers`, follow separate delivery rules instead. Values delivered this way are called managed settings.